**Return values of `client.Messages.New` in Go**

`client.Messages.New` in the Anthropic SDK for Go returns two values: a message and an error. Test `err != nil` before touching the message. After that check passes, the reply from the Claude API is in `message.Content`, which can be printed with `fmt.Printf` and the `%+v` verb.

```go
message, err := client.Messages.New(context.TODO(), anthropic.MessageNewParams{
	MaxTokens: 1024,
	Messages: []anthropic.MessageParam{
		anthropic.NewUserMessage(anthropic.NewTextBlock("What is a quaternion?")),
	},
	Model: anthropic.ModelClaudeOpus5_6,
})
if err != nil {
	panic(err.Error())
}
fmt.Printf("%+v\n", message.Content)
```